**Q: Am I right that k12-check-for-understanding has Claude recheck an item after fixing it, and throw it out if it fails again?**

You are. After its two verification gates, this skill from Anthropic's anthropics/k12-teacher-skills repository tells Claude to fix what the gates found, rewrite both files (student handout and teacher guide), and re-run the gates on anything changed. The recheck matters because a repaired stem, or question text, can break a distractor (intended wrong choice) that was fine before. If an item still fails, the instruction is to "replace it rather than patch it again". Both files are rewritten in place in `$OUTPUT_DIR`, so the fixed version is the first one the teacher sees.